Does a developer need separate APIs for messaging a model and for running an agent in a sandbox? No, because one API offers both. Code that wants direct access to Claude models sends messages to Claude. Code that wants managed agent infrastructure runs agent sessions in managed cloud sandboxes, an offering called Claude Managed Agents, whose Agents, Sessions and Environments APIs are in beta. The single interface behind both kinds of access is the Claude API.